**`GET /v1/compliance/apps/sessions/remote/{claude_remote_session_id}/messages`**

This endpoint of Anthropic's Compliance API retrieves the transcript of one remote session. The path parameter `claude_remote_session_id` is a string holding the remote session identifier, which has the form `cse_...`. The transcript contains the user's prompts, the assistant's responses, and tool calls together with their results. Two kinds of content are not included: thinking blocks and images.

```http
GET /v1/compliance/apps/sessions/remote/{claude_remote_session_id}/messages
```